# Briefing: what a knowledge-wiki build costs and what limits the spend

**Subject.** The knowledge-wiki quickstart in the anthropics/claude-quickstarts repository, whose notebook reads a corpus once into a wiki on Claude Managed Agents (beta).

**The one measured figure.** A single corpus tier, `core`, was recorded. That run finished in 23 minutes and came to roughly $16 at list price. The agents that read ran on Claude Haiku 5.5, while Claude Sonnet 5.5 served as the lead agent and as the raw-documents baseline. Thinking stayed at the platform's default.

**What that figure covers.** `core` is the default tier. Its 8 filings, about 2.8 MB of text, are annual reports, proxies, a 10-Q and the deal's 8-Ks. The quickstart's demo questions and its measured comparison were written for this set.

**What it does not promise.** No figure was recorded for any other tier. A user's own run will differ with the models chosen and with API pricing at the time.

**First limit: the estimate.** Whatever the tier, the notebook cell that creates the agents prints a list-price estimate for the chosen corpus before the build begins. If the estimate is over `BUDGET_USD`, the notebook stops.

**Second limit: the cap.** The same budget is carried by the build session. On reaching it, the platform stops new work, to within one model request per working agent.

**What the user should hear first.** The setup file, skill.md, directs that the user be told the `core` cost before anything is fetched. For other tiers the message is that nothing was recorded, and that the notebook estimates the cost and stops when it is over budget.